Mei is porting a report generator. In the old code, reading past the end of a list stops the program with an error. In her new language the same read quietly produces an undefined value, and the report prints with a blank field.

The Claude Code Migration Kit's `templates/RULEBOOK.md` includes an example row for out-of-bounds indexing in its table of constructs with no equivalent. Depending on the language, the original code may raise, return a sentinel value or hit undefined behavior (UB), and the row advises replicating that behavior explicitly. It warns that a target that silently returns undefined where the original raises is "a defect factory." Mei therefore records in her rulebook that out-of-bounds reads must raise as the old code does, and every implementer follows that single mapping.